A strategy consultant is puzzled that DeepMind and GitHub, both on her AI watchlist, show no funding rounds at all. Rule 2 of the funding-digest skill, in the S&P Global plugin of Anthropic's anthropics/financial-services repository, accounts for it. Divisions and wholly-owned subsidiaries of larger companies return zero funding rounds, because their capital events are tracked at the parent level. The skill's examples are DeepMind under Alphabet, GitHub under Microsoft and BeReal under Voodoo.

There are two ways to detect such companies. The `status` field from `get_info_from_identifiers` shows `"Operating Subsidiary"`, and the file `references/sector-seeds.md` flags known subsidiaries with warnings. The skill skips these companies for funding queries. They can still appear in the digest as context, for example "acquired by [Parent]".